**Encryption key events, possibly missed. How to check manually?**

List your organization's customer-managed encryption keys, then validate each one. That is the catch-up procedure for encryption key events, such as `external_key.failed` and `external_key.recovered`, on organization webhooks (beta on the Claude API). These events report that your key management service keeps refusing a key, or that the key works again.

Reading the result is simple for a key that produced no event at your endpoint: `success` means you can stop there. The exception is when Messages API requests are failing, in which case `success` doesn't end the checks. At the start of each catch-up, also confirm that the webhook endpoint's `state` is `enabled`.